**Linked billing: link first, then bill**

Linked billing has two stages. An app built on Claude Platform OAuth first links a customer, meaning that an Admin or Billing member of the customer's Claude organization approves the app on `auth.claude.com`. The app then bills Claude API requests to that organization, which pays for the usage at its own rates. Anthropic's guide to both stages, "Link and bill a customer", starts with a test customer. Claude Platform OAuth is a Beta Service, so its endpoints, parameters and behavior can change, and it might not be suitable for production use.